`ZAK` is the name that the Zoom plugin's macOS Meeting SDK troubleshooting guide gives to the host token. The guide, part of the Claude plugin at `partner-built/zoom-plugin` in anthropics/knowledge-work-plugins, ties this token to the start path. If starting a meeting fails in a macOS app, the guide's advice is to validate the `ZAK` token. The item appears among its join/start flow errors.